Endpoint verification is a mandatory step in SEP-3415, the Model Context Protocol (MCP) Events Extension created 2026-10-05 (status Final), and it happens before webhook delivery is activated. It is a consent handshake, the pattern that WebSub, SNS and Event Grid use. With it, an attacker who names a victim's URL can cause only one POST per `(principal, victim-url)`, where the principal is the authenticated identity making the subscription. The verification cache is scoped per `(principal, url)`, so a verification completed by one principal does not waive the challenge for another.